**"Install ping" and exit status 2 on a throwaway runner**

When an egress test on a self-hosted Claude Code runner prints `Install ping` and ends with status 2, the runner image has no `ping` program. The example runner image is one such image, and adding the `iputils-ping` package fixes it. The same kind of message and status appear if `curl`, `getent`, `openssl`, or `timeout` is absent. All five programs are prerequisites of `egress-check.sh`, the script that verifies that the self-hosted Agent Proxy (public beta) answers and that other paths out of the runner are blocked.